A developer at an education platform wrote one timer for every missing event, starting it from the attestation's timestamp. Then a result appeared with `status` `failed`, a `null` `current_value`, and no event marking the control as Failed, and she questioned whether the same starting point applied.

That case is row 11 of the daily Security posture check in the Claude Compliance API: the store lacks an attestation as Failed (`control_failed`). Rows 10 and 11 both re-read the Activity Feed and wait 15 days before storing and flagging a placeholder, the stand-in for the missing activity. The clocks start differently. For row 11, the 15 days count from the first run that shows the `status`. For row 10, where the response holds an attestation with no matching stored activity, they count from `attested_at`. On the first run for an organization, neither row waits: the placeholder is stored at once, with no review.